A tool call in a Claude Managed Agents session may have paused for approval while the PHP client was disconnected. Its event then sits in the history with an `ask` permission, no confirmation and no result, and it still needs an answer after the reconnect. Code that only records history IDs for deduplication would skip it, so the history pass also has to look for such calls. Both historical and live paused calls get an allow or deny decision, sent with `$client->beta->sessions->events->send()` as a `ManagedAgentsUserToolConfirmationEventParams` event.

```php
ManagedAgentsUserToolConfirmationEventParams::with(
    result: 'deny', // or 'allow'
    toolUseID: $event->id,
)
```